*I need numbers on lost reasoning for a report, and my teammate wants the literal error message. Is that one probe run or two?*

Two. `drop_block_probe.py` tests preserved thinking on models like Claude Opus 5.5 by replaying a capture directory that holds one conversation per file:

```text
python3 shared/preserved-thinking-migration/drop_block_probe.py captures/ --yes --json probe.json
python3 shared/preserved-thinking-migration/drop_block_probe.py captures/ --yes --mode error
```

The first command replays in `drop_block` mode, where the Claude API removes thinking blocks that no longer match their conversation, so it gives you the measurement. The second sets `prefix_mismatch_behavior` to `"error"`, so a mismatch is rejected with a 400 whose text your teammate can read. Both go to `/v1/messages`, and both are billed.